The source-management skill, part of Anthropic's Enterprise Search plugin, defines priority orders for connected sources according to query type. It has orders for five types: decision, status, document, people and factual/policy queries. The reasoning is that different kinds of question benefit from searching certain sources first. The skill attaches a condition to all of them: "Use these priorities to weight results, not to skip sources".